# Troubleshooting: no structured data from a Claude Agent SDK query

**Symptom.** You gave `query()` a JSON Schema to request structured outputs (JSON validated against that schema), but your message loop finds no data to use.

**Check 1: Are you reading the right message?** The validated data lives in the `structured_output` field of the result message, which arrives when the agent finishes. Identify that message first. TypeScript code compares `message.type` with `"result"`, and Python code tests for the `ResultMessage` class imported from `claude_agent_sdk`.

**Check 2: Did the run succeed?** A result message can report an error. If the agent's output never passes validation within the retry limit, you get an error in place of structured data. Use the full guard for your language before touching the field.

The TypeScript guard has four parts, including a test that the subtype is `"success"`:

```typescript
if (message.type === "result" && message.subtype === "success" && !message.is_error && message.structured_output) {
  console.log(message.structured_output);
}
```

The Python guard has three parts:

```python
if (
    isinstance(message, ResultMessage)
    and not message.is_error
    and message.structured_output
):
    print(message.structured_output)
```

Both versions confirm that `is_error` is false and that `structured_output` holds a value.

**Check 3: Does the program stop with an exception?** After a single-shot `query()` yields an error result, for example `error_max_structured_output_retries`, it throws in TypeScript and raises in Python. The guards above do not prevent that. Wrap the message loop in `try`/`catch` or `try`/`except` and handle the error there.